Ads Creation & Copy - Automations.app is a Claude marketplace plugin whose listing describes three kinds of creative output. It writes headlines, hooks, and CTAs (calls to action). It designs concepts for static ads and for carousel ads. It also writes scripts for UGC (user-generated content) video ads.